# Briefing: App Setup, Credentials and OAuth URLs for Zoom Team Chat

**Subject.** This briefing covers the configuration that a Zoom Team Chat integration needs, according to the Team Chat get-started guide in the partner-built Zoom plugin from Anthropic's `knowledge-work-plugins` GitHub repository. The guide distinguishes two integration types: the user type, built on the Team Chat API, and the bot type, built on the Chatbot API.

**The app.** Setup happens in Zoom Marketplace and has three parts in order. The developer creates a General App (OAuth), configures its scopes and feature settings, and gathers credentials from the app config. The guide refers readers to `concepts/environment-setup.md` for more on this stage.

**The credentials.** The guide names four values. `ZOOM_CLIENT_ID` and `ZOOM_CLIENT_SECRET` are listed without any condition on type. The other two carry a condition: `ZOOM_BOT_JID` is for the bot type, and `ZOOM_ACCOUNT_ID` is for bot-type use cases.

```
ZOOM_CLIENT_ID
ZOOM_CLIENT_SECRET
ZOOM_BOT_JID
ZOOM_ACCOUNT_ID
```

**The OAuth URLs for the user type.** After setup, a user-type integration works with two OAuth endpoints on `zoom.us`. Authorization goes through `https://zoom.us/oauth/authorize`. The token exchange goes through `https://zoom.us/oauth/token`. The two addresses differ only in their final path segment, and the guide tells developers to use them correctly, each for its own step.

**What to confirm before coding.** The app should be a General App (OAuth) with its scopes and feature settings configured. The client ID and client secret should be on hand, along with `ZOOM_BOT_JID` and, where the use case calls for it, `ZOOM_ACCOUNT_ID` when the integration is a bot.